**Q: When I drag a slider on one of the charts in the copilot-kit-ag-ui finance demo, that stays in the browser, right? No new turn for the agent?**

A: Correct. In the copilot-kit-ag-ui quickstart from anthropics/claude-quickstarts, the Claude Managed Agent supplies the starting numbers, and the sliders recompute the charts client-side without another agent turn.

The visual tools behind the charts are render-only: the result of calling one is the rendering itself. For that reason each handler in `backendTools`, the tool list given to the `@ag-ui/claude-managed-agents` adapter, ignores its input and returns a "rendered to the user" ack.